**Setting up Composer for Claude. Is the Anthropic package all I require, or is there a second dependency?**

Require two packages: the Anthropic PHP SDK, `anthropic-ai/sdk`, and Guzzle 7, `guzzlehttp/guzzle:^7`. A single Composer command installs them together in your project directory:

```bash
mkdir claude-quickstart && cd claude-quickstart
composer require "anthropic-ai/sdk" "guzzlehttp/guzzle:^7"
```

Then create `quickstart.php` and begin it by loading Composer's autoloader, ahead of the code that uses the SDK:

```php
<?php
require 'vendor/autoload.php';

use Anthropic\Client;

$client = new Client();
```

Run the file with `php quickstart.php`. Before you do, either sign in with `ant auth login` or set `ANTHROPIC_API_KEY`, since the SDK picks up those credentials automatically.